A developer at a small travel agency built an assistant that loses what a client said as soon as a new conversation begins, and she cannot tell which fix suits her case. The "Agents that remember" workshop from Code with Claude 2026 is aimed at that question. It begins with a Managed Agent that is visibly amnesiac across sessions and adds memory primitives one at a time. The first is a memory store, which provides cross-session persistence. The second is the Dreaming Service, added so that the agent improves from its own transcripts. The workshop states its goal directly: "You'll leave knowing exactly which lever to reach for when your own agent forgets." She would work through the two additions in that order.